# Migration checklist: older key names and values in Claude Desktop on 3P

Suppose an existing managed configuration for Claude Desktop on 3P contains these entries:

```json
{
  "coworkVmIpv6Enabled": true,
  "inferenceGatewayAuthScheme": "sso",
  "inferenceGatewayOidcAuthFlow": "browser"
}
```

All three still work, and each has a newer counterpart.

**`coworkVmIpv6Enabled` was renamed.** The key that gives the workspace VM an IPv6 address carried this name before Claude Desktop 19.28495.0 and is now `workspaceVmIpv6Enabled`. Because later versions read both names, the old name serves a fleet that still includes earlier releases.

**The `"sso"` value is deprecated.** The replacement is a different key: `inferenceCredentialKind: "interactive"`. The listed values of `inferenceGatewayAuthScheme` (since version 1.3036.0) describe how the gateway credential is sent: `bearer`, the default, for an `Authorization: Bearer` header, and `x-api-key` for a header of that name. No end date has been set for `"sso"`.

**`inferenceGatewayOidcAuthFlow` is deprecated as a whole key.** Introduced in version 1.25927.0, it selects how the identity provider sign-in for the gateway runs: in the system browser (`browser`, the default) or through the OS Microsoft Entra broker (`broker`). Its successor is `inferenceIdpAuthFlow` paired with `inferenceIdpOidc`. Wait until every desktop in the fleet is on a release that reads those keys before changing over. The old key has no end date.

While `browser` remains in use, the identity provider needs the redirect URI `http://127.0.0.1:<port>/callback` registered, or `http://127.0.0.1/callback` in the case of Entra.